**Worked example: reviewing a paid subscription with the Zoom Commerce API**

A developer at a Zoom partner is building an internal tool that shows the partner's paid subscriptions, the details of one of them and how it has changed. The endpoints below come from the Commerce reference, `commerce.md`, in the rest-api skill of the partner-built Zoom plugin for Claude (repository anthropics/knowledge-work-plugins). All paths are relative to the base URL `https://api.zoom.us/v2`.

**Step 1: list the paid subscriptions.** The tool's first screen calls the operation `getAllSubscriptions`, which gets the paid subscriptions for a Zoom partner.

```
GET https://api.zoom.us/v2/commerce/subscriptions
```

**Step 2: open one subscription.** For the detail screen, the subscription number goes into the path in place of the `{subscriptionNumber}` placeholder. This operation is `getSubscriptionDetails`, and it gets the subscription details for the number given.

```
GET https://api.zoom.us/v2/commerce/subscriptions/{subscriptionNumber}
```

**Step 3: show the changes.** Adding `/versions` to the same path calls `getSubscriptionVersions`, which gets the changes, or versions, of the subscription with that number.

```
GET https://api.zoom.us/v2/commerce/subscriptions/{subscriptionNumber}/versions
```

The three paths nest: the collection is `/commerce/subscriptions`, a single subscription adds its number, and its versions add one more segment. Steps 2 and 3 use the same path parameter, so the tool needs only the subscription number to fill in both paths.

Before implementing any of these calls, the developer follows the warning in `commerce.md`: scope names are defined per operation and frequently use granular names, so the exact scopes should be checked on the Zoom API Hub page for each operation.